The `computer_toolset_20260801` toolset takes the place of the earlier computer use tool when code moves to Claude Sonnet 5.6. Swap the old tool for the toolset, and drop the beta header that the old tool needed. Then revise both the request and the agent loop, the code that runs Claude's actions and returns the results. The loop needs attention because, with the toolset, Claude Sonnet 5.6 can send several actions in a single turn.